**Q: After a Zoom meeting ends, where does the API keep who attended, the Q&A and how the polls turned out?**

Data about finished meetings sits under `/past_meetings/{meetingId}` in the Zoom Meetings API. The Meetings reference in the Zoom plugin for Claude (anthropics/knowledge-work-plugins) lists these `GET` operations, each shown with its operation ID from Zoom's OpenAPI document:

```
GET /past_meetings/{meetingId}                pastMeetingDetails
GET /past_meetings/{meetingId}/instances      pastMeetings
GET /past_meetings/{meetingId}/participants   pastMeetingParticipants
GET /past_meetings/{meetingId}/qa             listPastMeetingQA
GET /past_meetings/{meetingId}/polls          listPastMeetingPolls
```

For attendees use `/participants`, for the Q&A use `/qa`, and for poll results use `/polls`. The bare path returns the past meeting's details, and `/instances` lists past meeting instances. The poll results call is tagged Polls, while the other four are tagged Meetings. Each path follows the base URL `https://api.zoom.us/v2`.